**Claude Code across the project lifecycle**

Claude Code is designed to be a coding partner for an entire software project, and writing code is only one part of its role. It can help with every step of development, from initial setup through deployment and maintenance. That lifecycle is divided into five stages: Discover, Design, Build, Deploy, and Support and Scale. Claude Code has tasks it can take on in each of the five.